**My script uppercases `row.group.model` for chart labels and crashed on `None`. I did group by model, so is this a Claude API bug?**

That result is expected. Grouping by a dimension in the beta Usage and Cost Analytics API doesn't mean every row has a value for it. Rows with no value show `null`, and code execution usage is an example: its `model` is `null` even when results are grouped by `model`. Guard for it, as in this Python SDK example:

```python
import anthropic

client = anthropic.Anthropic()

rows = client.beta.organization.analytics.usage.list(
    starting_at="2026-09-01T00:00:00Z",
    ending_at="2026-09-08T00:00:00Z",
    group_by=["model"],
)

for row in rows:
    label = row.group.model or "no model"
    print(label.upper())
```

The same check applies to any other dimension you group by.